**Getting a user prompt for unreviewed shell commands**

Sometimes the inference provider returns no verdict on a shell command in a Manual mode session in the Claude tab (Claude Desktop 19.39161.1 or later, including Amazon Bedrock Mantle deployments). The default is that the command goes ahead, although Claude can refuse when the request's content, such as excessive length, kept the review from happening. To have Claude ask the user before such a command, set `Bash` to `"ask"` in `builtinToolPolicy`.